Four teams at a diagnostics company are each trying AI, and none knows what the others have learned. The learning and development manager wants a regular event to fix that. Anthropic's "Enterprise AI Transformation Guide for Life Sciences" suggests structured opportunities for cross-functional learning, such as a monthly AI showcase where pilot teams present their work. The purpose is to evangelize AI adoption and foster knowledge-sharing. The guide says these sessions should include three things: live demonstrations in scientific or regulatory workflows, before-and-after comparisons of documentation time or analysis speed, and open discussion of the validation approaches and safety considerations discovered along the way. The manager can use those three items as the agenda for each team's slot.